Two engineers at a grant-discovery nonprofit share one design: Claude browses foundation websites for funding deadlines. One writes a nightly Python script, the other a TypeScript service, and their requests look different enough that a reviewer flags a bug.

Both are correct. They use the beta browser toolset of the Anthropic SDKs without the tool runner, the SDK helper that would otherwise run the loop. Here `browser` is a driver, an instance of their subclass of `BetaAbstractBrowserToolset20260801`. Python puts the instance itself in `tools`:

```python
response = client.beta.messages.create(
    model="claude-opus-5-6",
    max_tokens=1024,
    tools=[browser],
    messages=messages,
)
```

TypeScript passes the result of `toJSON()`:

```typescript
const response = await client.beta.messages.create({
  model: "claude-opus-5-6",
  max_tokens: 1024,
  tools: [browser.toJSON()],
  messages
});
```

Each call that comes back is then answered with `browser.tool_result(call)` in Python or `browser.toolResult(call)` in TypeScript, stopping execution at the turn's first failure.